**Checklist: from an individual Claude Console account to a first usage report**

A solo developer has been reading numbers off the Claude Console's Usage page (`platform.claude.com/spending/api-usage`) and Cost page (`platform.claude.com/spending/cost`) and now wants them in a script. The Usage and Cost API returns similar data programmatically: granular, historical API usage and cost for an organization. These are the checks to make first.

1. **Confirm the product.** The Usage and Cost API is a legacy API supported for Claude Console organizations. Claude Enterprise organizations can't call it. Its endpoints belong to the Admin API, which also isn't available to organizations on the claude.ai Team plan.
2. **Set up an organization.** An individual Console account can't create an Admin API key. It must first set up an organization on the Organization settings page, `platform.claude.com/settings/organization`. A developer whose company already has a Console organization can use the Admin API with that organization.
3. **Pick a credential with organization reach.** A Console Admin API key (`sk-ant-admin01-...`) works. So does an access token with the `org:admin` scope, or a personal or service account key scoped to the organization. A workspace key doesn't work, and neither does any other key scoped to one workspace.
4. **Choose the endpoint.** Usage is at `/v1/organizations/usage_report/messages`, and cost is at `/v1/organizations/cost_report`.

This cURL request asks for one week of usage in daily buckets:

```bash
curl "https://api.anthropic.com/v1/organizations/usage_report/messages?\
starting_at=2025-01-08T00:00:00Z&\
ending_at=2025-01-15T00:00:00Z&\
bucket_width=1d" \
  -H "anthropic-version: 2026-10-21" \
  -H "x-api-key: $ANTHROPIC_ADMIN_KEY"
```

Because this API is legacy, a developer who is starting a new integration should build it on the Usage and Cost Analytics API, which is in beta.